Dmitri writes grant applications for a community theater and subscribes to Claude Max. A friend mentioned having adjusted an option related to improving Claude's models, and Dmitri wants to review his own choice, but he doesn't know what the option is called or where it is explained.

The term he needs is model improvement privacy settings. Users of the Claude Free, Pro and Max plans have these settings and can change them. The instructions are in the Anthropic Privacy Center at privacy.claude.com: he opens the Consumers collection, the one for Free, Pro and Max plans, and selects the article "How do I change my model improvement privacy settings?" If he wants background before deciding, the same collection also contains "Is my data used for model training?"